Austin Lau of Anthropic uses paired examples to show where Claude chat ends and Claude Cowork begins. "How do I VLOOKUP something?" belongs in chat, whereas going through one's spreadsheets and changing every VLOOKUP to INDEX MATCH belongs in Claude Cowork. In another pair, asking what to cover in a business review meeting is chat. Reading the last three months of meeting notes in a Google Drive folder and building a QBR deck from a template is Claude Cowork.